Monday morning, the developer behind a veterinary clinic's appointment-booking agents notices something odd. Her self-hosted Claude Managed Agents server is supposed to have Claude look over the agents' sessions every day, yet she sees no fresh results and her inbox is empty.

The daily review is risk detection, and its troubleshooting guide addresses both symptoms: a check that didn't run and an email that didn't arrive. It is at https://platform.claude.com/docs/en/managed-agents/self-hosted/risk-detection/troubleshooting.

A few facts help her tell the two apart. Risk detection emails when a daily check finds new high-risk sessions or pauses an agent, and it needs a mail server connected to the server before it can send alerts. To check immediately, she clicks **Run check** in the console on her server. Checks skip very large sessions, and some servers can't run risk detection at all.